**Q: To set up MCP tunnels for Claude Managed Agents, I'll need to open inbound ports on our firewall so Anthropic can reach in. Yes?**

No inbound firewall rules are needed. MCP tunnels link Claude Managed Agents to Model Context Protocol (MCP) servers inside your private network, and the connection starts from your side. You deploy a lightweight gateway, and that gateway makes a single outbound connection. Anthropic states that the design involves no public endpoints and that traffic is encrypted end to end. When Anthropic announced MCP tunnels on May 19, 2026, the feature was in research preview, and getting started required requesting access.